A newly created Claude Code cloud scheduled task waits until one of its triggers matches before it runs. To see it work without waiting for a schedule, an API call, or a GitHub event, go to the task's detail page, which opens automatically after you click **Create**. The control there that launches a run at once is **Run now**. These tasks, once named routines, are a research preview feature.